# Worked example: a monthly cap with no weekly limit

An administrator of a Claude Enterprise organization billed in USD wants one member held to $500.00 a month, with an explicit exemption from any weekly cap. Two calls to Set Spend Limit, a method in the Claude API's beta organization API, accomplish this.

The first call sets the monthly cap, with the amount in cents:

```bash
curl https://api.anthropic.com/v1/organizations/spend_limits \
    -H 'Content-Type: application/json' \
    -H 'anthropic-version: 2026-10-21' \
    -H "Authorization: Bearer $ANTHROPIC_API_KEY" \
    -d '{"amount": "50000", "scope": {"type": "user", "user_id": "user_01WxYzAbCdEfGhJkMnPqRsTu"}, "period": "monthly"}'
```

The second call goes to the same URL with the same headers and this body:

```json
{"amount": null, "scope": {"type": "user", "user_id": "user_01WxYzAbCdEfGhJkMnPqRsTu"}, "period": "weekly"}
```

Here `null` is an explicit no-limit override, and it reaches only this member's weekly period. Because periods resolve independently, the $500.00 monthly cap continues to apply. The technique is not for the `organization` and `workspace` limits of Claude Console organizations (early access preview), which always carry an amount.

Each successful call returns a `BetaSpendLimit` object marked `"type": "spend_limit"`. Fields in an example 200 response include `id`, `amount`, `currency`, `is_enabled`, `period`, `scope`, `created_at` and `updated_at`. There is also `auto_raise`, an object holding `expires_at`, `reverts_to` (with an `amount` and `"type": "amount"`) and `spend_limit_increase_request_id`.

If either call comes back with HTTP 403, the administrator looks at `error.details.error_code` in the body. Set Spend Limit defines two codes with that status, `spend_limits_admin_api_writes_not_enabled` and `sandbox_egress_restricted`. General HTTP errors are possible too.